Account Owners on a Claude Team or Enterprise plan have organizational data exports available to them, and those exports can contain conversations that never appeared in a member's chat history. The conversations in question are incognito chats, the temporary chats started with the ghost icon. Members on these two plans should know that choosing incognito mode doesn't exclude a conversation from the export.